**I listed compartment IDs in my CMEK key policy on Claude Platform on AWS. Does that lock down `kms:DescribeKey` too?**

No. Compartment IDs in the `StringEquals` entry limit encryption and decryption on a customer-managed encryption key (CMEK). To restrict every call to specific workspaces, `kms:DescribeKey` included, replace the `aws:SourceArn` value with a JSON array of full workspace ARNs:

```json
"ArnLike": {
  "aws:SourceArn": [
    "arn:aws:aws-external-anthropic:<REGION>:<AWS_ACCOUNT_ID>:workspace/<WORKSPACE_ID_1>",
    "arn:aws:aws-external-anthropic:<REGION>:<AWS_ACCOUNT_ID>:workspace/<WORKSPACE_ID_2>"
  ]
}
```

Make this change in both statements for `aws-external-anthropic.amazonaws.com`: the encrypt/decrypt one and the describe one. Each workspace ID starts with `wrkspc_`. Once both statements list full ARNs, the `StringEquals` entry becomes optional, so you can keep or remove it.